**Q: So the user approved the extra permissions, my MCP client got a new token, and the same request failed again. Do I just keep looping until it goes through?**

No. Stop after a few attempts. In the Model Context Protocol (MCP) authorization specification, version 2026-07-28, the last step of step-up authorization (requesting a new access token with more scopes) is to retry the original request with the new authorization no more than a few times. If the request still fails, your client treats the result as a permanent authorization failure.

The limit is worded as "a few times" without an exact number, so choose a small cap for your client. These rules apply to MCP clients on HTTP-based transports that support authorization.